An auction house turns appraisers' notes into short lot descriptions. Its Claude API requests were minimal on Claude Sonnet 4.6: a prompt, a small output limit, and no setting about reasoning. The developer expects the identical request to behave identically on Claude Sonnet 5.

It won't. On Claude Sonnet 4.6, a request with no `thinking` field ran without thinking. On Claude Sonnet 5 the same request runs with adaptive thinking, which is on by default. `max_tokens` is a hard limit on total output, meaning thinking plus response text, so reasoning now draws on the allowance that once held only the description. The developer should revisit that value.

For a workload that had thinking off on Claude Sonnet 4.6, the recommendation is to try thinking on with lower effort levels on Claude Sonnet 5. Turning it off entirely remains possible with `thinking: {type: "disabled"}`.